Brazilian INSS records and Mexican IMSS records have abbreviations that differ by one letter, and each type has its own pair of tools in a Claude marketplace connector. For INSS records in Brazil, the tools are `inss_list_employments` and `inss_list_owners`. For IMSS records in Mexico, they are `imss_list_current_employments` and `imss_list_employment_records`. All four belong to Belvo MCP, the connector through which Claude can use someone's own financial information.